**It all worked on Claude Platform on AWS while I tested as an administrator. What will I lose when I swap in a tight custom policy for production?**

You may lose two AWS STS permissions that you never had to think about. Every caller of Claude Platform on AWS needs `sts:GetWebIdentityToken` and `sts:TagGetWebIdentityToken`. Administrator access already includes both. So do three AWS managed policies: `AnthropicFullAccess`, `AnthropicLimitedAccess` and `AnthropicReadOnlyAccess`. A principal with any of these needs no extra STS statements.

A custom policy has to grant both actions explicitly. If you write only `aws-external-anthropic` actions into it, the production role's requests fail with a 403 `permission_error` naming the denied STS action, whether it signs with SigV4 or uses an API key.